A laptop backup belonging to a developer at a flower-delivery company has gone missing, and it held a file with a Claude API key. The team wants any such key to be useless away from its office and servers.

The Claude Console gained an IP allowlist for organizations on November 5, 2026, in beta. Requests to covered services from addresses not on the list were refused, which limited where a leaked API key could be used. Entries could be IPv4 addresses, IPv6 addresses, or CIDR ranges (blocks of addresses written as one entry), up to 1,000 per organization.

The team would add its office and server addresses in the Claude Console. The refusal applied to covered services, so the team should check what IP allowlisting covers. Any legitimate machine left off the list would have its requests to those services refused too.